**If a session is listed, I can read all of it, correct?**

*And presumably `created_at` is when the user actually began.*

Neither assumption always holds for Compliance API local sessions (Claude Enterprise sessions on users' machines). Being listed means that at least one Claude API call was captured. Individual messages can still be marked unavailable, for instance when Anthropic's data-handling policies withhold their content.

The start of capture for your organization also sets a boundary. A session that had finished before that point has no captured calls and is absent from the list. One that was in progress at that point is listed, and its `created_at` is the time of the first captured call, which is later than the moment the user opened the conversation.